**Q: My parity check from the Claude Code Migration Kit says every single scenario diverges, and I'm panicking a little. Where should I look first?**

A: Start with the referee, the comparison of the port against the original. In Step 6 of the kit's Run 1 (toml 0.10.2, Python to TypeScript, 2026-06-10), the parity referee itself shipped 2 bugs before the port showed any. One was whitespace differences in the comparator. The other was JSON.stringify silently converting NaN and -Infinity to null. The lesson added to the kit's README is to debug the referee before believing its verdicts, because 12/12 "diverge" usually means a broken referee, not a broken port. That run finished at 12/12 byte-identical after JSON normalization.